**We archived an old workspace, and I'm now trying to detach its service accounts. I thought this delete always came back 200, but I'm seeing a 400. What's going on?**

The archived state explains it. The Claude API's Remove Workspace From Service Account endpoint, `DELETE /v1/organizations/service_accounts/{service_account_id}/workspaces/{workspace_id}`, returns HTTP 400 when the workspace named in the path is archived. The endpoint is idempotent in that it returns 200 for a membership that was already removed, but that doesn't mean every request succeeds. A script that loops over many workspaces should expect a 400 for each archived one it targets.